**We issued the MCP tunnel proxy's server certificate ourselves for specific hostnames. What happens to it now that we're adding a route for our identity provider in Claude Enterprise?**

It has to be renewed. A new route gets a new tunnel hostname, built from the route name and the tunnel domain. A route named `auth`, for example, becomes something like `auth.abc123.tunnel.anthropic.com`. Your certificate isn't a wildcard, so renew it with one that covers this hostname as well as your existing ones.

Wildcard certificates need no work here. One such certificate, like the one that the setup component produces, already covers the route's new hostname.

After checking or renewing the certificate, apply the change to the running tunnel stack.